Custom tools in Claude Managed Agents self-hosted sandboxes (beta), where your worker runs tools you implement, support 20 models:

- Fable: `claude-fable-5-2`, `claude-fable-5-1`, `claude-fable-5`
- Mythos: `claude-mythos-5-2`, `claude-mythos-5-1`, `claude-mythos-5`, `claude-mythos-preview`
- Opus: `claude-opus-5-6`, `claude-opus-5-5`, `claude-opus-5`, `claude-opus-4-8`, `claude-opus-4-7`, `claude-opus-4-6`, `claude-opus-4-5-20251101`
- Sonnet: `claude-sonnet-5-6`, `claude-sonnet-5-5`, `claude-sonnet-5`, `claude-sonnet-4-6`
- Haiku: `claude-haiku-5-5`, `claude-haiku-4-5-20251001`